**Q: I've done launch reviews for years. What does the product-legal plugin's default framework expect to turn up most often under its regulatory category?**

The Eight-Category Launch Review Framework in Anthropic's Product Counsel plugin (`product-legal`, in anthropics/claude-for-legal) names three common findings for regulatory / sector-specific review. The first is expansion into a regulated sector without the supporting infrastructure that the regime requires, meaning contracts, controls and disclosures. The second is a feature that could be used by a regulated audience, such as children, without the protections the applicable regime requires. The third is international expansion into a jurisdiction that has localization, licensing or notice requirements.